Certain Code sessions won't reach a new device through a Claude Desktop on third-party (3P) import, so the user asks an administrator to copy their data instead. A session begun with no folder chosen is one, and the last screen shows no folder for it. A Windows session working in a folder on a mapped network drive is another. The third group consists of sessions whose folders the last screen places under **Folders with Code sessions that can’t be imported**.